**Folder trust dialog at launch**

The folder trust dialog, which Claude Code shows at launch, was shortened in version 2.1.353 on December 18, 2026. After the change it showed three things only: the folder or repository being trusted, one warning, and a docs link. Those replaced the earlier lists of the folder's rules, hooks and settings files.